The preserved thinking migration is a workflow in the `claude-api` skill, the open-source Agent Skill that gives Claude reference material for the Claude API. It belongs to the skill's Messages API coverage and targets conversation-history edits that invalidate `thinking` blocks. The workflow does three things with such edits: it finds them, measures them, and fixes them. A developer starts it with this subcommand:

```text
/claude-api preserved-thinking-migration
```